The seo-ai-visibility skill's content rewrite guide, in Anthropic's small-business plugin, gives a three-step pattern for pages built around customer questions: short answer first, then the detail, then `FAQPage` schema markup, which is justified because the content genuinely is a FAQ (a set of frequently asked questions). One of its example entries shows the answer-first order:

```
## How fast can you get here in an emergency?

Usually within 2 hours during business hours, same day outside them. If
we can't make it in that window we'll say so on the phone rather than
leave you waiting.
```